**"You at the front": who does what?**

This is one of five roles for dividing a research workflow with an AI, taught in Claude Academy's AI Fluency for Scientists (beta). You take the opening step: you frame the question and decide what matters. The AI helps carry out everything that follows, which means it searches the literature, plans the analysis, runs the analysis, interprets the results and drafts the write-up. The course doesn't rank this role above the other four, since the right choice depends on the work and on where your judgment matters most. You remain accountable for the work even though the AI performs most of the steps.